Newsroom staff at Gareth's paper use Windows laptops, Macs and a few Linux machines, and one file path cannot suit them all. He had been planning three separate configurations for Claude Desktop on 3P (third-party mode).

The `platformOverrides` attribute of `sessionStatusLine`, the key that shows a program's first line above the message box, avoids that. It takes a `command` under `win32`, `darwin` or `linux`. Systems left out run the setting's own `command`, which must be set even if all three have one.

```json
{
  "sessionStatusLine": {
    "command": "/opt/news/status",
    "platformOverrides": {
      "win32": { "command": "C:\\Program Files\\News\\status.exe" }
    }
  }
}
```

A `win32` path starts with a drive letter; `darwin` and `linux` paths have no drive letter and no backslash. A wrongly formed path, or an unknown name such as `windows`, turns the status line off on every operating system. Older versions reject the setting, so Gareth updates all devices first.